**Q: What comes back at the top level when I call the Claude Enterprise usage report, and is the version header mandatory?**

The `anthropic-version` header is optional on `GET /v1/organizations/analytics/usage_report` (Get Token Usage Over Time). The response has five top-level fields: `data` (the time buckets), `data_refreshed_at` (the timestamp of the newest data refresh the request reads), `has_more` and `next_page` (pagination), and `organization_id` (the ID of the Organization).

```bash
curl -G https://api.anthropic.com/v1/organizations/analytics/usage_report \
    -H 'anthropic-version: 2026-10-21' \
    -H "Authorization: Bearer $ANTHROPIC_API_KEY" \
    -d 'starting_at=2026-09-01T00:00:00Z'
```

Your organization must be on a Claude Enterprise plan, and the API key needs the `read:analytics` scope. This is a legacy endpoint, so new integrations should use `GET /v1/organizations/analytics/usage` in the Usage and Cost Analytics API.